**Language coverage of Claude**

Language coverage under Claude's multilingual support extends to most world languages that use standard Unicode characters, for both the input Claude processes and the output it generates. Coverage does not mean equal results, because performance varies by language. Widely spoken languages are where Claude is particularly strong. Languages with fewer digital resources are still handled with meaningful capability.